**Testing that a Claude for Government tenant restriction blocks access**

A tenant restriction, the `Anthropic-Allowed-Tenant-Ids` allowlist that your proxy injects into Claude for Government requests, can be tested before a broad rollout:

1. Temporarily set the proxy's allowlist to a tenant ID you do not own. Any validly formatted ID works.
2. Sign in to your own tenant from a browser that routes through the proxy.

The **This account isn't permitted from this network** page should appear. In the same configuration, a direct API request should return HTTP 403 with `tenant_restriction_violation`.